# Timeline: one week of Anthropic PHP SDK releases, 17 to 23 November 2026

Four versions of the Anthropic PHP SDK (`anthropic-sdk-php`) shipped in this week, mostly for billing, administration and failure notifications.

**17 November, version 1.10.0.** Billing was the theme. The SDK gained beta support for the `billing_policy` request parameter, the `contract_spend_limit_reached` error code on messages, the `user_profile_billing_not_authorized` code, and a set of codes for linked billing refusals. Webhook events for external key failure and recovery also appeared.

**19 November, version 1.11.0.** Claude Code managed settings became reachable through the Admin API, and Admin API plugin methods gained the `sandbox_egress_restricted` error.

**20 November, version 1.12.0.** This release contained a single feature, the `image_dimensions_too_large` error code.

**23 November, version 1.13.0.** External Storage joined the Admin API beta. Webhook events for external storage failure and recovery came with it, and Message Batches creation received a new error code.

The two sets of webhook events are easy to confuse because both pair a failure with a recovery. Events about external keys date from 1.10.0, while events about external storage date from 1.13.0. A PHP webhook receiver that alerts on both kinds should use 1.13.0 or later.

Two of the week's features were betas when released: the `billing_policy` parameter in 1.10.0 and External Storage in 1.13.0.